**Q: Claude Code's Firebase plugin only handles Firestore, not Realtime Database, correct?**

No, it covers both databases. For Firestore, the Firebase plugin for Claude Code supports document operations, and its marketplace listing names three of them: get, delete and query. For Firebase Realtime Database, the plugin supports read and write operations. A Firestore query can be requested in ordinary language; the listing offers "Query all users from my Firestore collection" as an example prompt. Both sets of database operations appear among the plugin's key capabilities.